A wound care nurse helps with claims at her clinic. A note describes an ulcer but never says how deep it goes, and she is tempted to assume it is shallow. The `icd10-cm-skill` in Anthropic's Claude for Healthcare plugin tells Claude not to fill such gaps. It says not to infer chronicity, severity grades, laterality, episode type or diabetes-complication links that the note doesn't state. The ulcer case is its own example. A code with a severity character, L97.x1x ("limited to breakdown of skin"), requires the note to actually stage the depth. Otherwise the claim uses unspecified severity, L97.x19. Since this note gives no depth, the unspecified-severity code applies. The rule behind it is to code exactly what the clinician documented, never above it and never below it.